A sailing trip assistant on Claude Opus 5 relies on a weather tool whose provider has just gone down mid-chat. The developer wants Claude to stop seeing the tool, but deleting it from `tools[]` would invalidate the entire prompt cache.

Mid-conversation tool changes, a Claude API beta, can revoke it. The request sends the beta header `inline-tools-2026-09-15` or `mid-conversation-tool-changes-2026-07-01`, and the app appends a system message holding a `tool_removal` block to `messages[]`. In Python:

```python
messages.append({"role": "system", "content": [
    {"type": "tool_removal", "tool": {"type": "tool_reference", "name": "get_weather"}},
]})
```

The `tool_reference` object identifies the tool by its name. Placement is restricted: the removal message must sit immediately before an assistant message, or be last in `messages`. Appending it as the final message of the next request meets that rule, and the cached prefix survives.